Marisol runs a small catering business and wants an autonomous agent to build her an order-tracking app instead of the sample app that ships with the code. Her developer has cloned Anthropic's Long-Horizon Coding Agent Demo (GitHub repository anthropics/riv2025-long-horizon-coding-agent-demo), built for AWS re:Invent 2025 and now archived and unmaintained. Where do the instructions for a new app go?

Each new project gets its own directory, `prompts/{PROJECT_NAME}/`:

```
prompts/
  myapp/
    BUILD_PLAN.md         # Required: full project specification
    EXAMPLE_TEST.txt      # Optional: example test for the agent to follow
    DEBUGGING_GUIDE.md    # Optional: project-specific debugging tips
```

Only `BUILD_PLAN.md` is mandatory, since it carries the full specification. The developer can add `EXAMPLE_TEST.txt` to give the agent a test to imitate, and `DEBUGGING_GUIDE.md` to record tips specific to this project. The agent finds these files through the `PROJECT_NAME` variable.